Professor Joseph Powell of the Garvan Institute of Medical Research told Anthropic, in a customer Q&A, that his research addresses one key challenge: how the genetic differences between people functionally act to cause disease. He said the answer can guide the right therapies to patients and, most importantly, accelerate the identification of new targets for drug development. His team had generated genomic information on individual cells from tens of thousands of people, hundreds of terabytes in all, and was using AI tools to speed up the analysis.